**Q: Does someone have to remember to run renewal-tracker by hand every week?**

No. The commercial-legal plugin in Anthropic's claude-for-legal repository includes a renewal-watcher agent that runs the renewal-tracker skill on a schedule, weekly by default. The agent's primary output is Mode 2, the "coming up" report of contracts with approaching cancel-by deadlines. It posts that report to the channel named in the plugin's config file, `~/.claude/plugins/config/claude-for-legal/commercial-legal/CLAUDE.md`, under the `## House style` section, in the setting for where work product goes. That entry in the config file therefore determines where the team sees the scheduled report.